**I'm worried the agent in Anthropic's Sentry autofix quickstart will hand me sloppy patches. Can something check its work before I do?**

Yes, through the extension the quickstart calls Outcomes. Kick off the Claude Managed Agents session with `user.define_outcome` and a rubric instead of `user.message`. A grader then sends weak fixes back to the agent for another iteration.

The quickstart's `CLAUDE.md` suggests a rubric with three checks. The new test has to fail before the fix is applied. The whole test suite has to pass afterward. The diff should touch only what the root cause needs. Outcomes is one of the optional extensions meant for after the base fix loop is working.